A warehouse systems developer named Tomasz keeps seeing his draft Claude Code plugin command start creating records before it has everything it needs, and it ends without telling anyone what happened. He wants an outline for a job that involves several calls to an external service.

The plugin-dev toolkit's mcp-integration guide (in `anthropics/claude-plugins-official`) describes a "Multi-Step Workflow" pattern for commands that use MCP (Model Context Protocol) tools. It has five steps:

1. **Setup** gathers all required information.
2. **Validate** checks data completeness.
3. **Execute** runs a chain of MCP tool calls.
4. **Verify** confirms that all steps succeeded.
5. **Report** gives the user a summary.

The first two steps come before any call in the Execute chain, which addresses Tomasz's early starts. Verify and Report come after it, so his command ends with a check and a summary.